**Lab: build a Go agent whose search results can be cached**

In this lab you connect a search tool to Claude Opus 5.6 through the Go SDK's tool runner, a beta feature that executes tools and repeats requests for you. Document search is a good subject because its output is bulky, and bulky results gain the most from `cache_control`, the marker that lets prompt caching serve them to later API calls.

**Part A: the tool.** Define your own `SearchDocumentsInput` type with a `Query` field. Then call `toolrunner.NewBetaToolFromJSONSchema` with a name, a description and a handler.

```go
searchDocuments, err := toolrunner.NewBetaToolFromJSONSchema(
	"search_documents",
	"Search documents for relevant information.",
	func(ctx context.Context, input SearchDocumentsInput) (anthropic.BetaToolResultBlockParamContentUnion, error) {
		return anthropic.BetaToolResultBlockParamContentUnion{
			OfText: &anthropic.BetaTextBlockParam{
				Text:         fmt.Sprintf("Found 3 documents matching: %s", input.Query),
				CacheControl: anthropic.NewBetaCacheControlEphemeralParam(),
			},
		}, nil
	},
)
if err != nil {
	log.Fatal(err)
}
```

*Check:* the handler returns two values, the content union and an error. `CacheControl` belongs to the text block under `OfText`, because the Go runner cannot currently set it on the outer `tool_result` block.

**Part B: the run.** Create the runner from a tool slice and a parameter struct, then drive it to the end.

```go
client := anthropic.NewClient()
ctx := context.Background()

runner := client.Beta.Messages.NewToolRunner(
	[]anthropic.BetaTool{searchDocuments},
	anthropic.BetaToolRunnerParams{
		BetaMessageNewParams: anthropic.BetaMessageNewParams{
			Model:     anthropic.ModelClaudeOpus5_6,
			MaxTokens: 1024,
			Messages: []anthropic.BetaMessageParam{
				anthropic.NewBetaUserMessage(anthropic.NewBetaTextBlock(
					"What do our documents say about load testing?",
				)),
			},
		},
	},
)

finalMessage, err := runner.RunToCompletion(ctx)
if err != nil {
	log.Fatal(err)
}
fmt.Println(finalMessage)
```

*Check:* `Model`, `MaxTokens` and `Messages` are nested inside `BetaMessageNewParams`, which `BetaToolRunnerParams` wraps. `RunToCompletion` takes the context and hands back the final message along with an error.